**Nearest neighbor search with Voyage AI embeddings**

Nearest neighbor search finds the document whose embedding lies closest to a query's embedding, and it is how semantic search with Voyage AI works. In Python, embed both sides with `voyage-4`, score with `np.dot`, and select the top score with `np.argmax`.

```python
import numpy as np
import voyageai

vo = voyageai.Client()
documents = [
    "Rivers provide water, irrigation, and habitat for aquatic species, vital for ecosystems.",
    "Apple's conference call to discuss fourth fiscal quarter results and business updates is scheduled for Thursday, November 2, 2023 at 2:00 p.m. PT / 5:00 p.m. ET.",
]
query = "When is Apple's conference call scheduled?"

doc_embds = vo.embed(documents, model="voyage-4", input_type="document").embeddings
query_embd = vo.embed([query], model="voyage-4", input_type="query").embeddings[0]
similarities = np.dot(doc_embds, query_embd)
print(documents[np.argmax(similarities)])
```